Old and new releases of self-hosted Claude Managed Agents disagree on the authorizer version when your own authorization service (policy engine) controls access. The old release takes nothing but `auth.server/authorizer@v1`, and 0.20.0 fails to start with that value. The edit therefore belongs only in the new release's settings, found in `server.config` on Kubernetes. A service or proxy that inspects the `X-Cma-Extension-Interface` header should be made to allow either version. The value that 0.20.0 needs is `auth.server/authorizer@v2`.